Someone on a Pro, Max, Ultra, Team, or Enterprise plan who works in the Claude Code CLI, in Desktop, or in the VS Code extension has access to Anthropic's feature for orchestrating parallel subagents. So does anyone using the Claude API, Amazon Bedrock, Vertex AI, or Microsoft Foundry. Across all of these, that feature, dynamic workflows in Claude Code, is generally available.